Whether an employee can sign in to Claude and whether that employee can open Claude Cowork are two different questions on a Claude Enterprise plan. The first, who is able to log in, is answered by single sign-on (SSO). The second, which Claude product surfaces the person may use, is answered by role-based access controls (RBAC). An admin who wants one department to reach Cowork while another does not is working with RBAC.